**Q: I added an allow rule for Grep to my settings file on Linux, but Claude Code still searches through Bash. How do I get the real Glob and Grep tools?**

An allow rule in a settings file doesn't restore them. On macOS, Linux, and WSL, where Claude Code omits Glob (file name search) and Grep (content search) by default, name them in a flag when the session starts:

- `--tools` gives you only the tools you list, so listing `Grep` without `Glob` brings back Grep alone.
- `--allowedTools` restores both tools when you name either one.

```
claude --allowedTools Grep
```

That command brings back Glob as well as Grep. If you build on the Agent SDK, its equivalent options have the same effect.